Each time outcome evaluation finishes for an iteration of a Claude Managed Agents session, a subscribed webhook endpoint is notified. The unit is the single iteration, so a handler should read the notice as "this iteration's evaluation is done" and nothing broader. Among the beta session webhooks, the event type that carries this notice is `session.outcome_evaluation_ended`.